The Economist - Graphs plugin in the Claude marketplace lists a single tool, named `economist_trump_approval_tracker`. No other tool appears on its listing page. According to that listing, the plugin retrieves and visualises data from The Economist's Trump tracker, covering the president's popularity at national and state level and on various issues.